**Which planning topics does the Claude for Financial Advisors meeting prep check? Just rebalancing and taxes?**

It covers more than those two. The template behind the plugin's `/pre-meeting` skill has a Planning Opportunities section written as a checklist of seven items:

1. Rebalance
2. Tax-loss harvesting
3. Roth conversion
4. RMD / QCD planning (required minimum distributions and qualified charitable distributions), if applicable
5. 529 funding
6. Beneficiary and estate document review
7. Insurance / liability gaps

Each item is an unchecked box followed by a short note, such as the status or opportunity for 529 funding. A plan snapshot and a tax snapshot sit beneath the checklist.